**Q: We had this defect before and the fix didn't stick. Does the 8D from root-cause-capa in the Claude for Manufacturing plugin deal with that anywhere?**

It does, in D7. The 8D is the corrective action report with sections D1 to D8, and in the skill's draft D7 is the system-level change. The skill also runs a recurrence check, carried forward from the search made when the nonconformance report (NCR) was created. Where that check found a CAPA (corrective and preventive action) that failed, D7 addresses why the earlier fix did not hold. D7 is among the sections populated from the evidence, along with D1 to D5.